A purchase order spends the owner's money, and an email to a supplier goes out in the owner's name and spends goodwill. Because of those stakes, neither may be sent without an explicit yes under the rules of inventory-planner, the stock-reordering skill in Anthropic's small-business plugin. The approval request has to be informed, so the skill has Claude name the vendor, list the line items and give the total first.